**Telling which cloud served a request**

At Camille's company, one department runs Claude Code through Amazon Bedrock and another through Google Cloud. She charted trace data by an attribute that looked like the vendor field, and every row said `anthropic`.

She picked `gen_ai.system`, which on the `claude_code.llm_request` span is always `anthropic`. The attribute that varies is `gen_ai.provider.name`, an OpenTelemetry GenAI semantic convention attribute that spans include on Claude Code v2.1.300 or later:

| Where requests go | `gen_ai.provider.name` |
| - | - |
| Amazon Bedrock or its Mantle endpoint | `aws.bedrock` |
| Google Cloud's Agent Platform | `gcp.vertex_ai` |
| Anything else | `anthropic` |

Camille regroups her chart by `gen_ai.provider.name`. Both attributes sit on spans, the timed step records from Claude Code's tracing, which is in beta and off by default.